**Where in the admin console do I undo the block on other accounts in Claude Desktop?**

In the Enterprise Admin Console, go to **Organization settings > Desktop 3P > Connection** and look under **Desktop sign-in**. The block is the setting that keeps personal accounts and other organizations' accounts out of Claude Desktop after a member has used the app signed in to your organization.

You can loosen it by allowing one more organization on the **Allowed organizations** list, or remove it, either on every device or on a single device. The console shows the **Block other accounts after a member signs in** switch and the **Allowed organizations** row only if your organization has ever turned on the switch or already has a saved list.